`hosts` is a top-level field of the report that `claude plugin validate --json` produces, and it requires Claude Code v2.1.328 or later. It contains `named` hosts together with `unread` parts of the plugin that could reach other hosts. The value is `null` when the run can't list them. The field isn't a complete inventory, because a plugin can reach hosts that don't appear in it.